`/emails/mailboxes/{email}/messages/{messageId}` addresses a single email in the Zoom Mail API. According to the Mail reference of the Zoom plugin for Claude, the path itself supports GET and DELETE. Three POST sub-paths update the email, move it to the TRASH folder and move it out of the TRASH folder.

```
GET    /emails/mailboxes/{email}/messages/{messageId}          get_email
DELETE /emails/mailboxes/{email}/messages/{messageId}          delete_email
POST   /emails/mailboxes/{email}/messages/{messageId}/modify   update_email
POST   /emails/mailboxes/{email}/messages/{messageId}/trash    trash_email
POST   /emails/mailboxes/{email}/messages/{messageId}/untrash  untrash_email
```